**Data freshness in financial prompts to Claude**

Data freshness refers to how current the figures in a financial analysis need to be. Consider it when you write a prompt for Claude, and specify which of two things you need: the latest available data or specific historical data. A historical request names its period, for example Q1 2023 through Q4 2024, while the other kind says that you want the latest available figures.